Seeing strategic advice arrive as thread events on a session's event stream means the application is using Claude Managed Agents, where the consulted model was set through `advisor` in the agent's `multiagent` block. Seeing it arrive inside a response as `advisor_tool_result` blocks means the call went through the Messages API, whose request carried an `advisor_20260301` tool definition in `tools`. The output format thus identifies the setup behind it. Both are versions of the advisor, the beta feature that lets a working model consult a higher-intelligence one.